The unified HIPAA configuration is an organization setting on Claude Enterprise plans. It lets an organization's Business Associate Agreement (BAA) with Anthropic cover these products under one configuration:

- Chat
- Claude Code (local mode), in the terminal and the Code tab of Claude Desktop
- Cowork (local mode), in Claude Desktop
- Unified Claude, which combines chat and Cowork in one experience
- Claude Code cloud sessions, such as Claude Code on the web
- Scheduled tasks that run in the cloud
- Remote Control

Coverage does not extend to every feature. Cowork in the cloud is one feature that the configuration leaves out.